**How a prompt fits into the wider context**

Conversation history, attached files and system instructions all contribute to the context that shapes an AI's behavior, and a well-crafted prompt works alongside them as part of it. This is why the move toward context engineering leaves the craft of writing prompts just as important: prompt engineering is one of its fundamental building blocks. Anthropic takes this position in "Best practices for prompt engineering for 2026," dated November 10, 2025.